Three technicians make up Dwayne's whole pool maintenance crew, and he wants the fourth to be someone who meshes with the group. He'd like that feeling to count in the scoring.

The hiring-screener skill in Anthropic's Small Business plugin doesn't accept "Culture fit" in its rubric, the list of things the job actually requires. Its rubric reference says the phrase is not a criterion: it is the place unexamined preference hides, and it will not survive being read aloud. The replacement is whatever the owner actually means by it, stated as behavior. The reference offers this example: "Has worked in a small team without a dispatcher, self-directed on route." Dwayne's job is to say what meshing looks like in practice. If he means someone who can run a route with nobody directing them, that sentence can be checked against a resume and scored.